The Amazon Bedrock edition of Anthropic's Prompt Engineering Interactive Tutorial, which lives in the anthropics/courses repository on GitHub, has a CONTRIBUTING.md file that explains how to report problems. It welcomes contributors to use the GitHub issue tracker for two purposes: reporting bugs and suggesting features. Before filing, a contributor is asked to check the existing open issues and the recently closed ones to make sure that nobody else has already reported the same thing.